An entrepreneurial culture and a preference for quality over quantity characterize TRY, Norway's largest communications group, and a possible strategic partnership suited both. TRY found that potential in the collaborative way Anthropic handled implementation and continuing support. The Anthropic case study on TRY names this as the thing that set Claude apart from competing AI solutions when the group chose Claude Enterprise.